Ingrid operates a maintenance-scheduling assistant for a bus fleet. Its main agent is gaining tools from a retired helper, some that only read schedules and some that rewrite them, and her dispatch code forwards whatever tool name arrives to a backend shared with other services.

Two rules from the fold step of Anthropic's single-agent-loop-kit apply, a fold being the move of a subagent's API calls into tools the main agent calls directly. The first is to mark the tools that change something, so that the harness, the code running the agent, can put an approval step in front of them. The second is "Only run what you declared": the code that executes the main agent's tool calls should accept the tools it was given and nothing else, never passing an arbitrary tool name through to a shared backend.

Ingrid flags the schedule-editing tools and makes her dispatcher reject undeclared names.